**If a poisoned dependency gets into our sandbox image, would Anthropic catch it?**

*Security review question. We build our own image for Claude Managed Agents self-hosted sandboxes from a public base image plus third-party packages.*

It would not. When you self-host sandboxes for Claude Managed Agents (beta), Anthropic cannot verify your worker build, and it inspects neither the sandbox image nor the runtime. A supply-chain compromise in that image, such as the tampered package in your scenario, is undetectable from Anthropic's side.

Image quality and runtime hardening belong to your team. Drop unnecessary Linux capabilities, run as a non-root user, and use a read-only root filesystem. Restrict outbound traffic to the endpoints your tools require as well, since without egress restrictions a compromised tool execution can reach arbitrary external hosts.